Valves in a commercial greenhouse open through the grower's own controller, and an agent decides when to water. The first prototype fires the controller the instant the agent asks, with no check in between.

Claude Managed Agents reports such a request as an `agent.custom_tool_use` event, meaning that the agent invoked a custom tool, one whose calls the client application runs. The event is not an unconditional order. The client first reads the event's `evaluated_permission` field to see whether it should run the call and send back a result.

When the call is to be run, the application operates the valve and then answers with a `user.custom_tool_result` event, posted to `POST /v1/sessions/{id}/events`. Custom tools have this event to themselves: built-in tools appear as `agent.tool_use` and MCP tools as `agent.mcp_tool_use`, so a handler for the greenhouse controller matches on `agent.custom_tool_use` specifically.